**A 400 error for an S3 file name such as `Q3 report.xlsx`**

The name `Q3 report.xlsx` fails with a 400 error in Claude Managed Agents on Amazon Bedrock (beta), and retrying does not help. Copy the file to a name that starts with an ASCII letter or digit and contains only ASCII letters, digits, `.`, `_` and `-`, then send the new name. Folder names must meet that rule too. The address, which ends without a `/` and allows 255 bytes per name after the bucket and 1024 bytes overall, is the `s3_uri` of an `s3_object` resource.

```json
{"s3_uri": "s3://my-bucket/finance/Q3-report.xlsx"}
```